**Where does a slider drag or a "Save" click belong?**

Dragging a slider, flipping a toggle, making a selection, sorting or filtering rows already on screen, opening or closing a content section, hovering over a visualization or clicking one of its data points: all of these stay out of Claude's chat input. So does pressing "Send," "Save," or "Mark complete" to confirm or run an action that has already been prepared. Claude's design guidelines assign these interactions to the MCP App itself, meaning the interactive interface that a developer builds to appear inside a Claude conversation.